# Decision Guide: Which Part of MCP Authorization Applies?

The Model Context Protocol (MCP) treats authorization as optional for servers. These questions lead to the right starting point.

**Does the server use the stdio transport?** The OAuth flow is for HTTP-based transports. A stdio server should retrieve credentials from the environment, and because it runs locally it can also use credentials from libraries embedded in the server.

**Is it an HTTP server whose clients act on behalf of a user?** Use the standard MCP authorization flow, which has OAuth 2.1 (IETF draft `draft-ietf-oauth-v2-1-13`) as its core framework. The user logs in and consents in a browser, and an authorization server issues an access token for the MCP server. Authorization is strongly recommended when a server works with user-specific data such as emails or documents, needs to audit who performed which actions, or rate-limits usage per user.

**How will the client identify itself?** It can present a pre-registered ID or a metadata document. The second option rests on the OAuth Client ID Metadata Document specification, IETF draft `draft-ietf-oauth-client-id-metadata-document-00`, which defines client IDs that are URLs. The authorization server must be able to fetch the `client_id` URL from its own network. If the authorization server supports Dynamic Client Registration (DCR) with an open `registration_endpoint`, anyone can register a client, so disable DCR when clients don't depend on it and restrict registration otherwise.

**Is the need machine-to-machine or enterprise-managed authorization?** Both subjects are covered by MCP's Authorization Extensions.